**Exploring a big codebase without flooding the conversation**

Elena has inherited a large web application and needs to understand how logins stay valid over time. When she asks Claude Code to explore directly, file after file is read into the conversation, filling the context she wanted to keep for the actual fix.

She can delegate the research to a subagent so that only the findings come back. The subagent reads files in its own context window and reports a summary, which keeps those file reads out of her main context. A plain request is enough:

```text
use a subagent to investigate how our auth system handles token refresh
```

Elena then works from the summary in her main conversation. Claude Code also allows custom subagents to be defined with their own tools and prompts, should her team want one for a particular kind of investigation.